**Q: What does Anthropic mean when it says everyone is becoming more full-stack?**

"Everyone becomes more full-stack" is a heading in Anthropic's 2026 Agentic Coding Trends Report. It describes a pattern in which people use AI to augment their core expertise while expanding into adjacent domains. Security teams use AI to analyze unfamiliar code, research teams use it to build frontend visualizations of their data, and non-technical employees use it to debug network issues or perform data analysis. The report says this challenges the long-held assumption that serious development work can only happen in an IDE, or that only professional engineers with specialized tools can solve problems with code. In its words, the barrier between "people who code" and "people who don't" is becoming more permeable.